**Traffic that always leaves from the same addresses**

Some organizations send all their Claude API requests from public IP addresses that are fixed and under their own control. Such an organization can have covered endpoints, among them those for agents, sessions, and vaults in Claude Managed Agents (beta), turn away callers from every other address. The feature that does this is IP allowlisting, itself in beta. Check your platform first, because Managed Agents supports it on the first-party Claude API and nowhere else.